Every month a regional sales analyst presents figures to his managers. The slides have to use the company's standard layout, and he is tired of swapping out charts that don't suit the numbers behind them. He wants to know whether an AI slide builder has improved on either point.

Anthropic said on December 16, 2026 that Claude for PowerPoint, its add-in for Microsoft PowerPoint, had improved on both. In the post "Advancing Claude for Microsoft 365," the company wrote that Claude "is now better at following your company's templates and choosing charts that make sense for your data." The claim is Anthropic's own, made as part of its update to deck building. The analyst can try it once an admin installs the add-in from the Microsoft 365 admin center, where Excel, PowerPoint and Word share one listing.